The `external_key.failed` event needs requests in order to fire. It belongs to Claude Platform organization webhooks (beta), and Anthropic sees a key management service (KMS) refuse a customer-managed encryption key only when a request uses that key. At about one Messages API request a minute in each workspace that uses the key, the event usually arrives within 30 minutes of the key being disabled or Anthropic's access being removed. Less traffic delays it, and with no requests it might not arrive. Requests might still succeed at the moment it does.